Factual correctness and legal precision are two suggested criteria for evaluating legal summaries written by Claude. Factual correctness asks that the summary accurately represent the facts, legal concepts, and key points found in the document. Legal precision concerns wording and references: terminology, along with references to statutes, case law, or regulations, must be correct and aligned with legal standards.